Eleven tool names that begin with the prefix `prediction-markets___` belong to one Claude marketplace connector. After the prefix they read `GetExchanges`, `GetMarketNews`, `GetMarketOverview`, `GetMarketRecap`, `GetOpenInterest`, `GetPMCSstats`, `GetPredictionMarketTotalVolume`, `GetPredictionMarkets`, `GetPredictionMarketsTaxonomy`, `GetPriceHistory` and `GetSimilarMarkets`, so a full name looks like `prediction-markets___GetPriceHistory`. A twelfth tool, `x_amz_bedrock_agentcore_search`, carries no such prefix. Together these make up the 12 tools listed for Lukka Prediction Markets Data MCP.